**Q: What bullet styles can I get from the S&P Global tear-sheet skill, and which one applies if I don't pick?**

`createBulletList(items, style)` in the S&P Global plugin's tear-sheet skill accepts two styles. The default is "synthesis", which sets a left indent of 360 DXA (0.25") with a hanging indent of 180. The other is "informational", which sets a left indent of 180 DXA and no hanging indent. In both styles, each item becomes its own paragraph that starts with a "•" text run, set at size 18 with spacing of 60 after.

```javascript
const indent =
  style === "synthesis"
    ? { left: 360, hanging: 180 }   // 360 DXA left, hanging indent for bullet
    : { left: 180 };                 // 180 DXA, no hanging
```